**A colleague opened the Claude Console and couldn't rename or archive a workspace. We're on Claude Platform on AWS. What might be missing?**

Check their role first. On Claude Platform on AWS, creating, updating or archiving a workspace from the Claude Console requires the Admin role. If your colleague doesn't hold it, the Claude Console isn't a route for those changes.

Two other places handle workspace management: the AWS Console, where you can also create, update or archive workspaces, and the Admin API. So the options are to have someone with the Admin role make the change in the Claude Console, to make it in the AWS Console, or to go through the Admin API.